**Briefing: Anthropic's "Build responsive web layouts"**

*What it is.* "Build responsive web layouts" is an article that Anthropic published on claude.com on October 10, 2025. It is filed under two products, Claude apps and Claude Code, and its subject is generating responsive designs that work across all devices without trial and error. A responsive layout is one that adapts to the viewport, the area in which a browser displays the page.

*The problem it describes.* By Anthropic's account, most developers reach a working responsive design by iterating. They write base styles, add media queries (CSS rules that apply at particular viewport widths) for common breakpoints, test by hand across devices, fix what breaks and go around again. The article grants that this process works. Its objections are that it consumes significant time, that edge cases still slip through, and that layout failures typically come to light during late-stage testing or in production.

*The two tools it offers.* The article says that Claude works in two ways, depending on need.

- **Claude.ai** is a browser-based interface that needs no installation. A developer pastes in layout requirements and gets back complete responsive HTML/CSS with proper viewport configuration and media queries. The article recommends it for learning responsive patterns and generating boilerplate.
- **Claude Code** is a command-line tool that analyzes the stylesheets already in a codebase, identifies viewport-specific issues and implements fixes directly in the files. As described in October 2025, it requires npm installation and API access, and it is built for refactoring responsive layouts in large codebases.

The two differ in what they work from: Claude.ai takes a description of a layout, while Claude Code takes existing project files.